Two environments run the same crossword-construction agent for a puzzle magazine. One sends model calls straight to Anthropic, and the other routes them through the publisher's model gateway. Their settings files match apart from the provider, yet only the direct one's requests carry `thinking.block_binding`.

The difference is a default. On a self-hosted Claude Managed Agents server, `inference.thinking_binding` is `true` unless `inference.provider` is `gateway`, in which case it starts as `false`. The setting controls whether the server sends the `thinking.block_binding` field and the `thinking-binding-controls-2026-08-01` beta. While it is off, models that omit thinking text by default lose their earlier reasoning with no error.

The developer first finds out whether the gateway forwards both the field and the beta. If it does, `inference.thinking_binding` should be set to `true` in the settings file, followed by a server restart. Among gateways, only `format: anthropic-messages` supports the setting.